**Q: Claude Free user here. Do my chats train the model, and how long is my stuff kept? Where do I check?**

Three articles in the Consumers collection of the Anthropic Privacy Center (privacy.claude.com) take up those questions, and that collection applies to Claude Free, Pro and Max plans. For retention, read "How long do you store my data?". For whether your own data goes into training, open "Is my data used for model training?". A separate article, "How Do You Use Personal Data in Model Training?", deals with the way personal data is used in model training. Since you asked about both storage and training, start with the first two titles.